A thinking block, the content block that holds Claude's reasoning, enters the prompt cache along with the tool results that come after it when a Claude API tool loop uses prompt caching.

```text
User:      What's the weather in Paris?
Assistant: [thinking] [tool_use: get_weather]
User:      [tool_result: 20°C, sunny]
```

In this exchange, the thinking ahead of the `get_weather` call is cached with the result that reports 20°C and sunny. Changing the `thinking` setting during the turn makes cached messages miss, so a new setting belongs at the start of the next turn.